Refusal categories, which classify requests that Claude declines, are stable on the Claude API, Amazon Bedrock (including bedrock-runtime), Claude Platform on AWS, Claude Models on Google Cloud (Anthropic managed and Google managed) and Microsoft Foundry. Twelve models support them: `claude-fable-5-2`, `claude-mythos-5-2`, `claude-fable-5-1`, `claude-mythos-5-1`, `claude-fable-5`, `claude-mythos-5`, `claude-opus-5-6`, `claude-opus-5-5`, `claude-opus-5`, `claude-sonnet-5-6`, `claude-sonnet-5-5` and `claude-haiku-5-5`.